In a language-tutoring chat app, replies from Claude appear live. The developer wants to tag each chat bubble with an identifier for the reply as soon as it begins, and she has been generating random labels herself. She also needs a cue for when a piece of text is about to start.

A Claude Messages API stream, requested with `"stream": true`, supplies both in its first two Server-Sent Events:

```
event: message_start
data: {"type":"message_start","message":{"id":"msg_...","type":"message",...}}

event: content_block_start
data: {"type":"content_block_start","index":0,"content_block":{"type":"text","text":""}}
```

The `message_start` event carries a `message` object whose `id` has the form `msg_...`, and she uses it as the tag. Next, `content_block_start` opens a block of content. It gives the block an `index` and a `content_block` object, here `{"type":"text","text":""}`, a text block that is still empty. She creates the empty bubble on that event.